The `db` capability on a Claude for Manufacturing live dashboard gives the dashboard's records somewhere to live. It is not declared so that the page can read them, since the published page never calls the database. A skill includes the declaration in the `Artifact` publish that creates the dashboard:

```
capabilities: {db: {}}
```

On later updates the skill omits `capabilities` altogether, and the page keeps what it already has.